**`groups` lists on mixed GovCloud upstreams**

A `groups` list on each upstream is how a Claude apps gateway keeps GovCloud traffic separate when it has upstreams both inside and outside AWS GovCloud (US). Without that separation, a developer's whole conversation can go to an upstream outside GovCloud without notice. Give every upstream a `groups` list, and keep each developer's groups on upstreams that are all inside or all outside GovCloud. The gateway server must run Claude Code v2.1.314 or later.